**Q: Do I need a completely different Agent Skills integration for each kind of agent architecture? I'm worried I have to handle local, cloud and sandboxed setups all at once.**

No on both counts. The core Agent Skills integration stays the same whatever architecture your agent has. Only the implementation details change, and they depend on two questions. The first is where the skills live: on a user's filesystem that a local agent can scan, or somewhere a cloud-hosted or sandboxed agent must reach by another mechanism. The second is how the model accesses skill content: by reading `SKILL.md` files itself, or through a dedicated tool or prompt injection that you provide.

You are not expected to cover every scenario. Answer those two questions for your own agent and implement the path that fits it.